Before announcing to her engineering team that Claude can now reach their issue tracker from Slack, Lena wants proof beyond having clicked through the setup screens.

Claude Tag offers two checks for a bundle, the set of access applied to a channel, a workspace or all of Slack.

First, look at both sides in admin settings at `claude.ai/admin-settings/claude-tag`. The bundle's page should list the new place under **Where it applies**, and the place's page should list the bundle as a row in its **Claude's access** table.

Second, run a test task in the pilot channel. It should use the bundle's connections, and the action should appear in the connected service's audit log under her organization's service account. Any other workspace or channel that needs the access must have the bundle applied there as well.